One design serves two purposes in the Claude Platform OAuth beta. An application that wants both Claude sign-in and Linked billing does not have to handle two different looks, because the button for each purpose has the same appearance. The one that starts signing in with Claude is called the sign-in button, and the one for Linked billing is called the Linked billing button; together they are the Claude buttons. As part of a beta, their surrounding endpoints, parameters, and behavior can change.